Notice that the Claude Managed Agents tool configuration below passes `enabled` and nothing else:

```php
use Anthropic\Beta\Agents\BetaManagedAgentsWebFetchToolConfigParams;

$webFetch = BetaManagedAgentsWebFetchToolConfigParams::with(enabled: false);
```

Leaving out `type:` is a style that depends on the SDK release. Releases of the Anthropic PHP SDK older than 1.0.0 demand a `type:` argument on most `::with()` calls, so Anthropic's PHP examples do not fit them as written. The version those examples require is PHP SDK 1.0.0 or later.